Writing the methods paragraph of her thesis, a graduate student realizes she cannot say how her cells were filtered or how the model was trained, because a labmate ran everything through one helper function. That helper was `run_velocity_analysis`, from the veloVI RNA velocity reference in the scvi-tools skill of Anthropic's bio-research plugin.

Its first half does four things in order: filter and normalize with scVelo (`scv`), compute moments (needed for some visualizations), register the spliced and unspliced layers with veloVI, and train with early stopping.

```python
scv.pp.filter_and_normalize(
    adata,
    min_shared_counts=20,
    n_top_genes=n_top_genes
)

scv.pp.moments(adata, n_pcs=30, n_neighbors=30)

scvi.model.VELOVI.setup_anndata(
    adata,
    spliced_layer=spliced_layer,
    unspliced_layer=unspliced_layer
)

model = scvi.model.VELOVI(adata)
model.train(max_epochs=max_epochs, early_stopping=True)
```

Unless her labmate changed them, `n_top_genes` was 2000 and `max_epochs` was 500, the function's defaults.